**Q: One of our inspectors wrote "surface looks wrong" with no number attached. What does the claude-for-manufacturing plugin do with a finding like that?**

It keeps the finding and labels it as an opinion. The plugin's nonconformance report (NCR) contract has a required boolean, `is_subjective`, for this purpose. A finding like "surface looks wrong" is captured as observed and flagged, because no measurable requirement was cited:

```yaml
condition_found: "surface looks wrong"
is_subjective: true
```

The flag serves the `root-cause-capa` skill, which consumes the NCR. That skill cannot run a computed pattern check against a subjective finding, and it needs to know that before trying.